**Q: Our platform team already works with OpenTelemetry. Before we roll out Claude Cowork more widely, I'd like to know whether we can keep an eye on its activity that way, or whether we'd need something different.**

OpenTelemetry will work for this, because Claude Cowork activity can be monitored with OpenTelemetry. Cowork is the Claude product for collaborating with Claude on shared workspaces and long-running tasks, and OpenTelemetry is a supported way to watch what happens in it. Since your platform team already uses OpenTelemetry, monitoring Cowork activity involves a technology they know.